A catering owner is asked to bid on a corporate lunch series and wonders what order of steps gets her to a price she can defend.

The pricing method of the proposal-builder skill, part of Anthropic's small-business plugin, lays out three steps for Claude. First, find comparable jobs, meaning past invoices and proposals for similar work. Second, build from the comparable and adjust for what is different about the new job, stating the arithmetic so the owner can read it. Third, check the result against the owner's rate card (her standard price list), if one exists.

For the caterer, that means starting from what she billed for earlier corporate lunches, showing how that figure was adjusted, and then comparing the total with her listed rates. The visible arithmetic lets her agree or change one number.